**SDK classes for the browser use tool and computer use tool**

Python SDK 1.12.0 and TypeScript SDK 0.132.0 for the Claude API add classes, in beta, for the browser use tool and the computer use tool. You subclass one of them and write one method per tool, implemented against your own browser or desktop automation. The SDK handles the rest of the cycle. It runs the tool loop, the URL and file policies you set for the browser, and your approval callback. The classes were announced on October 7, 2026.